**Where old permissions can linger**

You restricted an agent yesterday, yet some runs still have the wider tool set. On Claude Managed Agents (beta), look first at sessions created before the change, and update their tools while they are `idle`. Next check deployments, which stay on a pinned agent version until you repoint them. Finally, find other agents that list this one under `predefined_agents` in `subagents` or `workflows`, and update them, because they keep the pinned version too. All three gaps exist because an agent update reaches new sessions only.